An engineering manager has connected Slack, Microsoft 365 and Gmail to Claude Cowork, but typing "what did I miss?" doesn't say what kind of answer he wants. The suggested prompt for a message sweep spells out the sources, the time window, the grouping, the sorting and the draft length:

```
Sweep my unread Slack DMs and mentions, Teams activity feed, and Gmail inbox from the last 24 hours. Group everything by topic, not by app. For each topic, tell me whether it needs a reply from me, needs reading, or is just FYI. Draft a reply for everything in the first bucket and keep each to three sentences or fewer.
```

He copies it into Claude as written. Claude can save the resulting drafts in Slack and Gmail, but not in Teams, so Teams replies stay in the chat.